By late afternoon, a warehouse stock-reconciliation agent on the Claude API has pulled sixty shelf counts, each used once and never needed again. They still sit in the transcript, together with reasoning that Claude finished hours earlier. The developer considers writing a routine that deletes old entries, and she doesn't want the history rewritten as a summary.

Context editing covers this case. It is meant for agents whose context grows stale over many turns with old tool results and completed thinking. It clears tool results and thinking blocks according to thresholds that you can configure, which keeps the transcript lean without summarizing anything. That is the difference from compaction, which summarizes earlier context when a conversation nears the context window limit. Context editing works within a single session, so it suits the day's reconciliation run but does not carry anything over to tomorrow's.